**Our gateway only accepts bearer tokens. Can Claude for Outlook send one?**

*Every client of our LLM gateway authenticates with a bearer token, but the Claude add-in seems to put the token somewhere else. Do we need to change the gateway?*

A manifest setting handles it. The Claude Office add-ins (Claude for M365) can send the gateway's authorization token in either of two headers. By default the token goes in `x-api-key`. To switch it to `Authorization: Bearer`, set this in the add-in manifest:

```
gateway_auth_header: authorization
```

After making that change, list `authorization` explicitly in the `Access-Control-Allow-Headers` value that your gateway returns on the CORS preflight, because the `*` wildcard doesn't cover the `Authorization` header.